**A removed user can still reach the cloud provider**

After an admin removes someone from the console, that person's access to the cloud provider remains in place. Claude sessions on a cloud provider are authenticated by the provider and fall under its access policies, so any firm restriction on model access belongs there. The in-app controls play a narrower part, deciding which models a user may select within each app. Those controls are the model lists of Claude Code and of Claude Desktop on 3P, the cloud provider deployment of Claude Desktop.